Availability of the Files API, Claude Platform's upload-once file store, is not restricted to particular Claude models. Each platform's listing names the APIs that can use uploaded files, and every entry covers all models. That holds for the Messages API on four platforms and for Managed Agents on three, with Microsoft Foundry (hosted on Anthropic) listing the Messages API only. File type is a separate condition: a `file_id` reference in a Messages request works on models that support that type of file.